Priya administers tooling for a university research lab. A new data team has its own access group, and she wants to give that group its own Claude Code rules from a script. She tries `create`, then `update`, and neither method exists where she looks.

The method she needs is `set`. In the Anthropic TypeScript SDK, Claude Code managed settings for a single RBAC (role-based access control) group live in the beta resource `client.beta.organization.claudeCode.managedSettings.rbacGroups`, which offers `set` in place of `create` or `update`. The group's ID is the first argument, followed by the request parameters:

```typescript
const settings = await client.beta.organization.claudeCode.managedSettings.rbacGroups.set(rbacGroupID, { ...params });
```

The call sends POST to `/v1/organizations/claude_code/managed_settings/rbac_groups/{rbac_group_id}` and returns a `BetaClaudeCodeRBACGroupManagedSettings` for that group.